`/ip-legal:portfolio --report` is Mode 2 of the portfolio skill in the ip-legal plugin, part of Anthropic's claude-for-legal GitHub repository. It produces a report of intellectual property deadlines, such as renewals and maintenance fees, that fall within a chosen window.

```
/ip-legal:portfolio --report [--days 30|60|90|180]
```

The window is 90 days unless `--days` changes it. Before producing the report, Claude is instructed to refresh the computed deadlines for every asset in the register and not to rely on stored dates alone.